An HR partner is charting salary spend by department. He wants dollar amounts, a meaningful series name and his company's own colors. The `createBarChart` function in the `/build-dashboard` skill, from the data plugin of Anthropic's knowledge-work-plugins repository, takes all three through its `options` argument. It draws one Chart.js dataset:

```javascript
datasets: [{
    label: options.label || 'Value',
    data: data,
    backgroundColor: options.colors || COLORS.map(c => c + 'CC'),
    borderColor: options.colors || COLORS,
    borderWidth: 1,
    borderRadius: 4,
}]
```

`options.label` defaults to `'Value'`. `options.colors` replaces both fill and border; without it, the fill is each `COLORS` entry plus `'CC'` and the border is `COLORS` itself. `options.format` defaults to `'number'`, so he passes `'currency'` to get dollar amounts from the `formatValue` helper. The legend is hidden with `legend: { display: false }`.